Viktor, a consultant, returned from lunch to find that the research thread in his Cowork project had reported and a new drafting thread was already running. He hadn't started it.

His firm deploys Claude Desktop with its own model provider and has turned on the project coordinator. In that setup, after a thread's report, Claude in the project's chat can go on by itself. It starts the next thread or writes to one that is already there. It doesn't ask first, unless the organization has turned off Auto mode.

Approval inside a thread is a separate matter. Each thread asks Viktor about its own steps as its permission mode says, so the new drafting thread may still ask for his approval.